**`bundles.credentials.create` and `bundles.credentials.list` for Claude Tag**

`client.beta.organization.claudeTag.bundles.credentials.create` adds a credential to a Claude Tag bundle by sending POST /v1/organizations/claude_tag/bundles/{bundle_id}/credentials, and it returns `BetaClaudeTagBundleCredential`. Its companion, `list`, sends GET to the same path and returns `BetaClaudeTagBundleCredentialsPageCursor`. Both are beta methods of the Anthropic TypeScript SDK, and both take `bundleID` as the first argument, followed by a params object.

```typescript
const credential = await client.beta.organization.claudeTag.bundles.credentials.create(bundleID, { ...params });
const page = await client.beta.organization.claudeTag.bundles.credentials.list(bundleID, { ...params });
```